# Case study: five keys, one Claude Academy endpoint

An administrator has five API keys and wants the list of Claude Academy enrollments, the records of members' courses, from `GET /v1/organizations/academy/enrollments` in the Admin API. Only one key succeeds.

**Key A is a Developer API key.** The response is 401. The endpoint takes an Enterprise Admin API key, so a Console Admin API key would fail as well. A 401 also appears when a key was disabled or deleted, or when only part of it was sent.

**Key B belongs to an organization that isn't a Claude Enterprise organization.** The response is 400 with the message `this endpoint is not supported for this organization type`. The key has to come from a Claude Enterprise organization.

**Key C is for the parent organization.** The response is 404. The key must be created in claude.ai in the organization whose enrollments are wanted.

**Key D is in the right organization but lacks a scope.** A scope is a permission attached to a key, and this endpoint needs `read:academy`. The response is 403 with the message `Missing required scopes. Got: {scopes} Needed: {scopes}`. The fix is to create a key with that scope.

**Key E works.** It is an active Enterprise Admin API key, sent whole, created in claude.ai in the Claude Enterprise organization of interest, with `read:academy`.

One condition defeats even a key like E. If the organization has HIPAA readiness enabled, the endpoint isn't available to it and returns 404, with no solution. That 404 looks the same as the one for Key C, so any 404 calls for checking both causes.